A game studio's build engineer points Claude Code at an internal collector using `http/protobuf`. The collector rejects clients without a certificate, and its own certificate is signed by the studio's private certificate authority (CA).

This calls for mTLS on Claude Code's OTLP exporter, meaning both sides prove their identity with certificates. For `http/protobuf` and `http/json`, the client side is set with `CLAUDE_CODE_CLIENT_CERT` and `CLAUDE_CODE_CLIENT_KEY`, plus the optional `CLAUDE_CODE_CLIENT_KEY_PASSPHRASE`. The collector's CA is trusted through `NODE_EXTRA_CA_CERTS`.

```bash
export OTEL_EXPORTER_OTLP_PROTOCOL=http/protobuf
export CLAUDE_CODE_CLIENT_CERT=/path/to/client.crt
export CLAUDE_CODE_CLIENT_KEY=/path/to/client.key
export CLAUDE_CODE_CLIENT_KEY_PASSPHRASE=your-passphrase   # optional
export NODE_EXTRA_CA_CERTS=/path/to/studio-ca.pem
```

These settings cover metrics, logs, and traces (beta) sent over HTTP. A signal sent over `grpc` takes a different set, the `OTEL_EXPORTER_OTLP_*` certificate variables.